# How to turn off personal environments for Claude Code cloud sessions

Every Claude Code cloud session runs in a cloud environment. A *personal environment* is one that Anthropic hosts and a single person owns, such as that person's **Default** environment. An organization that wants to restrict what members do in cloud sessions, for example which domains they reach, puts the restrictions on its shared environments and then turns personal environments off. This takes a Team or Enterprise plan and an Owner role.

**Before you start:** ask everyone to push their work. A session already running in a personal environment continues only until it goes idle, and after that it can't run commands or reach its files.

1. **Prepare an environment for members.** Go to **Organization settings > Cloud environments** and add or edit a shared environment. To restrict its domains, select **Limited** network access and list the domains you allow. A self-hosted environment works instead if your organization has them available. With the unified HIPAA configuration applied, shared environments don't receive the domains allowed under **Allow network egress**, so follow the separate procedure for allowing a domain in a shared environment.
2. **Make it the default.** At **Organization settings > Claude Code**, pick it in the **Default environment** list. Personal environments can't be turned off until a default exists.
3. **Turn off the toggle.** Back at **Organization settings > Cloud environments**, switch off **Allow members to create personal environments**. Allow a few minutes for it to apply.

From then on, no new session, cloud scheduled task run, or project thread can start in a personal environment, and Owners get no exemption. Code Review, Cowork, and projects with no environment selected can still run in built-in environments that Anthropic manages rather than in your shared ones.